**Uploaded spreadsheets in competitive-analysis**

The `competitive-analysis` skill in Anthropic's anthropics/financial-services repository has a rule for users who upload an Excel or CSV file of competitor data. Before pulling any numbers, Claude is to confirm which columns map to which metrics. After that, the values go into the deck as they appear in the file. The skill's wording is "use values exactly as given, don't recalculate or re-round", and it calls this principle source-file fidelity.